A data analyst named Tomás wants Claude's shell commands kept out of his home directory, yet he fears his skills and plugins, which live under `~/.claude`, will stop working. He also notices that a repository he cloned ships its own sandbox path entries.

Claude Code handles both concerns when sandboxing is on and `permissions.blockReadsOutsideWorkingDirectories` (v2.1.257 or later) is `true`. After denying sandboxed commands read access to the home directory and other roots that hold user files, Claude Code re-opens what the session needs: the working directories, any worktrees Claude Code creates during the session, the session temp directory, and the parts of `~/.claude` that commands rely on, such as skills and plugins.

The cloned repository's entries carry no weight here. For as long as the block is in force, `allowRead` and `allowWrite` entries that come from repository settings don't count.